Nadia is building a small desktop tool for herself that shows her Zoom settings, her presence status and the people who act as her assistants. It only displays information, and she wants to know which permission to request.

An OAuth scope is a named permission that an app requests. The classic OAuth scopes reference in the Zoom plugin for Claude (`partner-built/zoom-plugin/skills/oauth/references/classic-scopes.md` in anthropics/knowledge-work-plugins) points her to `user:read`, described as "View your user information". Its 15 APIs are Get a user, List users, Get user summary, Get user settings, Get user permissions, Get a user presence status, Get a user's token, Check a user email, Check a user's PM room, List user assistants, List user schedulers, List a user's collaboration devices, Get collaboration device detail, Get meeting summary templates and Get Meeting Template detail. All three of her needs appear there.